A site reliability engineer is sizing the small service that hands out company skills to Claude in Office, and he needs to know how often one user can hit it.

The service is the bootstrap endpoint for Claude for M365 on a third-party platform. Besides scheduled calls, user actions trigger extra ones. For New chat and a first message, an open pane calls at most once every 30 seconds, measured from the last time it read the skills. Opening a list of skills always calls, unless an earlier call still awaits its answer or skills are still loading. A `/` typed while Claude is replying calls once the reply ends.

A pane has one of these calls open at a time and ends it after 10 seconds with no answer. Nothing else caps calls per minute, so a fast endpoint can receive many from someone who keeps reopening the list.